**Are three test cases enough to evaluate a Claude prompt?**

Three example inputs are enough while a prompt evaluation is first being developed, but they fall short for production. Evaluating a Claude prompt for production calls for a much larger number of examples and a wider variety among them. Claude Academy's "Claude with Amazon Bedrock" course makes this point about its own three-task evaluation dataset, the small set of AWS coding tasks it uses to test an example prompt.